Greenhouse sensors read their thresholds from a settings file with a nearly identical block per zone. The developer needs a small function that refuses any edit from Claude that could land in the wrong zone, or in none.

The farm's Python service implements the `str_replace` command of Claude Platform's text editor tool (`str_replace_based_edit_tool`, type `text_editor_20250728` for Claude 4 and later models) for `claude-haiku-5-5`. Counting before writing does the job:

```python
def safe_replace(file_path, old_text, new_text):
    """Replace text only if there's exactly one match."""
    with open(file_path, "r", encoding="utf-8") as f:
        content = f.read()

    count = content.count(old_text)
    if count == 0:
        return "Error: No match found"
    elif count > 1:
        return f"Error: Found {count} matches"
    else:
        new_content = content.replace(old_text, new_text)
        # Write ? for invalid Unicode, since an error here would leave the file empty
        with open(file_path, "w", encoding="utf-8", errors="replace") as f:
            f.write(new_content)
        return "Successfully replaced text"
```

The file is read as UTF-8. Zero matches and multiple matches each return an error string and leave it untouched; only a single match triggers the write.